A developer at a network-security company maintains a vulnerability triage tool on Claude Mythos 5.1 and wants the newer release. The pull request changing the model name is ready to merge, but nobody has checked whether the company may call the new model.

The target is Claude Mythos 5.2, the counterpart to Claude Fable 5.2 with the same capabilities. It is available only to organizations verified through Anthropic's verification programs, such as the Cyber Verification Program. Because availability depends on the organization, confirm that it has access to Claude Mythos 5.2 before switching model IDs.

Once access is confirmed, update the name in the Messages API code. In Python:

```python
model = "claude-mythos-5-1"  # Before
model = "claude-mythos-5-2"  # After
```